**Turn off thinking on Opus 5.6. How?**

You can't. Thinking is always on for Claude Opus 5.6, Claude Sonnet 5.6 and Claude Opus 5.5. The Claude API returns a 400 if you send `thinking={"type": "disabled"}` to these models, and lowering the effort level doesn't change that: the error occurs at every effort. A thinking budget (`budget_tokens`) also gets a 400.

Two forms work, and they are equivalent: leave the `thinking` parameter out, or send `{"type": "adaptive"}`. If your aim was less thinking, adjust `output_config.effort`, the setting that controls thinking depth. A Python example:

```python
response = client.messages.create(
    model="claude-opus-5-6",
    max_tokens=16000,
    output_config={"effort": "low"},
    messages=[{"role": "user", "content": "Hello"}]
)
```